Tomás, a staff accountant, wants Claude to pull revenue terms out of this week's signed contracts. The setup suggests adding a plugin first, but his company's admin manages plugins and this one has not been made available. He assumes he has to wait.

He can start today. For contract to ledger extraction in Claude Cowork, the Finance plugin is an optional starting point, and the extraction prompt works without it. Tomás skips the plugin step, points Claude at the folder holding his executed contracts, intake template and policy memo, and sends:

```
Extract the ASC 606 fields (performance obligations, standalone selling price, contract term, billing schedule, variable consideration) from every executed contract into the rev-rec intake sheet, and flag any that don't match a standard pattern for my review before booking.
```

Claude writes the populated intake sheet and the exception list back to his folder.